A private equity principal thinks a logistics company's forecast is too optimistic and wants a more cautious version that he can defend line by line. The datapack-builder skill, from the investment-banking plugin in Anthropic's financial-services repository, calls this the risk-adjusted Base Case and builds it when projections are included. Claude applies conservative adjustments to management's projections based on company-specific risk factors. Revenue growth takes a haircut, or reduction, reflecting execution risk and historical forecast accuracy. Margin expansion assumptions are moderated based on industry benchmarks and operating leverage. Capex (capital spending) assumptions rise if growth depends on them, and working capital requirements are added if understated. Synergy realization is delayed, if applicable, based on integration complexity. Every adjustment is documented with its rationale and supporting analysis.